Portfolio questions at a small brokerage often name four or five stock tickers at once. The engineer wrote a splitter that breaks each question apart and sends one Claude API request per ticker, assuming Claude can only ask for one price lookup at a time.

That splitter is usually unnecessary. Parallel tool use lets Claude place several `tool_use` blocks, each a request to run one tool, in a single response. Claude 4 and later models do this by default whenever a request benefits from multiple tools, so the whole question can go out as one request.

If fewer lookups arrive together than the engineer wants, targeted prompting is the lever. It raises the likelihood of parallel tool calls on all Claude models, and it can go in the system prompt or in a user message.